An `anthropic-ratelimit-requests-limit` value below the shared 600 per minute can show up when a Compliance API client lists cloud-run sessions. In one ordering, requests that clear the shared limit are counted a second time against a lower limit. The `anthropic-ratelimit-requests-*` headers follow whichever of the pair rejected the call, and on an accepted call they follow the one closer to running out, meaning fewer requests left. The ordering that triggers this is `order_by=updated_at` on the remote session list.